Before your code can look up the enforcement state of an end customer, change their details or delete their record on Claude Platform, it has to identify the record and authenticate as its owner. Authentication means the same credentials that were used to create the record, belonging to the organization that created it. Identification means the ID you saved back then, recognizable by its `uprof_` prefix. That record is the user profile, which you create once for each end customer.